Five metrics set the covered company beside four rivals in an equity research initiation report: revenue in billions of dollars, growth %, market share, gross margin and key differentiator. A 2x2 positioning matrix comes before that comparison table. After it, 2-3 paragraphs analyze strengths and weaknesses, market positioning, share gained or lost, and competitive moats. This is the content of Competitive Landscape, as laid out in the report template of the initiating-coverage skill in Anthropic's anthropics/financial-services GitHub repository (equity-research plugin).